**Code execution tool**

The code execution tool (`code_execution`) in the Claude API runs Python and Bash code in a sandboxed container. Claude uses it to analyze data and to generate files. It is a server tool, meaning that it runs on Anthropic's infrastructure and your application needs no handler code for it. The bash tool differs on this point: it is a client tool, and your application runs its calls.